Priya is deep into a long refactoring session in Claude Code and wants help building a plugin. She worries that installing seven skills' worth of guidance will crowd out the code she is working on.

The plugin-dev plugin (the Plugin Development Toolkit) handles this with progressive disclosure, meaning that each skill's material loads in three levels:

1. **Metadata** is always loaded and consists of a concise description with strong triggers.
2. **The core SKILL.md** loads when the skill is triggered. It is an essential API reference of about 1,500-2,000 words.
3. **References and examples** load as needed and hold detailed guides, patterns and working code.

Until Priya asks something like "create a hook", only the metadata for hook-development is present. The plugin's README says the design keeps Claude Code's context focused while providing deep knowledge when needed.